**The model decides how you shut off a custom tool**

To end Claude's use of a custom tool in an async tools conversation on the Claude Messages API, first check whether the model offers mid-conversation tool changes (beta). If it doesn't, reply to any new call with a result marked `failed` that explains the tool isn't available anymore. If it does, leave the tool's definition where it is and withdraw the tool through the block built for that purpose, `tool_removal`.